A volunteer coordinator at a food bank has less than an hour free this week and wants to learn how to get real work out of Claude. Her colleague at a partner organization is on a different plan, and she wonders whether the same training would suit them both.

Anthropic's webinar "Claude for Nonprofits: A Staff Guide to Making Claude Useful on Day One" fits both constraints. It runs 45 minutes, it is made for nonprofit staff, and it is built to be useful the same day. The session is available on demand on claude.com, so she can watch the recording when her schedule allows. It covers both the Team and Enterprise plans and labels each one, which lets her and her colleague each follow the parts that match their own plan.